Months ago, while experimenting, the author of a surf-forecast summarizer saved her agent with a fixed inference geography. She now wants one trial conversation without that setting, and she has already started it.

That conversation can't be changed. In Claude Managed Agents (beta, header `managed-agents-2026-04-01`), the setting is the `inference_geo` pin, which belongs to the agent's model configuration, and the model configuration can't change mid-session. Session updates reach only `tools` and `mcp_servers`.

The pin can be decided at two moments. One is when the agent is saved. The other is when a session is created, where a `model` override can set or clear the pin for that single session. For her trial, she creates a new session with a `model` override that clears the pin, and her saved agent keeps it for other sessions.